**Is Files API plus code execution only for crunching spreadsheets?**

Every example I've seen of Claude's code execution tool is a CSV analysis. I don't do data science, so is this combination irrelevant to me?

Data analysis is a natural fit, but it isn't the limit. On the Anthropic API, the Files API moves files in and out, and the code execution tool lets Claude run Python on them in an isolated container. Together they also suit:

- image processing and manipulation
- document parsing and transformation
- mathematical computations and modeling
- report generation with custom formatting

If your work involves transforming documents or producing formatted reports, you can upload the input, have Claude process it with code, and download what it generates.